Running a streamed, steerable session on a 5-series model in Claude Managed Agents (beta) leaves several choices. Opus and Sonnet share a numbering pattern, with `claude-opus-5-6`, `claude-opus-5-5`, `claude-opus-5`, `claude-sonnet-5-6`, `claude-sonnet-5-5` and `claude-sonnet-5`. Fable and Mythos share another, with `claude-fable-5-2`, `claude-fable-5-1`, `claude-fable-5`, `claude-mythos-5-2`, `claude-mythos-5-1` and `claude-mythos-5`. Haiku contributes `claude-haiku-5-5`. These models, along with `claude-mythos-preview`, are supported by the session event stream.